Five dollars is written `"500"` when capping the spend of a Claude Managed Agents session, since the figure counts cents; by the same rule `"2500"` means $25.00 and `"50"` means fifty cents. Using a string of digits keeps float rounding out of the value. Zero, leading zeros and decimals such as `"25.00"` are not allowed. The currency is the uppercase ISO-4217 code `USD`, the sole supported choice.

```python
budget = {"type": "limit", "max_list_cost": {"amount": "500", "currency": "USD"}}
```

These two values are the session budget's `max_list_cost.amount` and `max_list_cost.currency`.